**True or false: six claims about Claude Tag behavior in Slack**

The claims concern `reply_mode` and `guest_policy` in the Claude Tag API, which is in beta for Claude Enterprise organizations only.

*1. The reply mode is a plain string.* False. It's an object such as `{"type": "mention_only"}`. The four types, with their claude.ai names, are `automatic` (**Respond automatically**), `mention_only` (**Only when @-mentioned**), `always_awake` (**Always awake**) and `thread` (**Start a thread session for every top-level message**).

*2. Under `automatic`, Claude keeps reading indefinitely.* False. It reads the channel and replies when it can help, but it can stop reading by itself when the channel is quiet or busy. `always_awake` removes that self-initiated stop and otherwise acts the same.

*3. Under `mention_only`, every reply follows an @-mention.* False. Claude can reply unmentioned in a thread that it's already part of. In a code channel, one started from a parent channel, it also replies to a person's messages without a mention.

*4. The `thread` mode opens sessions under new top-level messages from workspace members.* True, with the exception that some messages don't start a session.

*5. A response to a channel's guest policy change means that any affected sessions have already ended.* False. The guest policy decides what Claude does while a Slack guest is present, and changing it on a channel can end running sessions, even through Set Up Slack Channel. They end in the background, and the response doesn't wait.

*6. Changing the guest policy on a workspace ends no session immediately.* True. A session in a channel that inherits the policy can still end on the next message that it receives.